"Won't that double our bill?" the finance lead at a ski-resort booking company asked when an engineer proposed testing Claude Opus 5.5 in the agent that fixes website bugs. The agent currently runs Claude Sonnet 5.5.

On the price list she is right. Each token price of Opus 5.5, including cache reads, is twice the Sonnet 5.5 price. Per solved task, the gap can almost disappear once effort, the per-request setting that trades intelligence for cost, is lowered. On Anthropic's SWE-bench Pro subset, whose scores are not comparable to the public leaderboard, Sonnet 5.5 at its default `high` solved 87.6% for $0.11 USD per solved task. Opus 5.5 at `low` solved 87.4% for $0.12 USD, about 7% more, and the solve rates were inside run-to-run noise.

The engineer should run both configurations on the company's own tickets and report cost per solved bug.